**Migration plan: moving a project to a new Claude Platform workspace**

This plan covers the `ant` CLI on developer machines and in CI. A profile is a named bundle of `ant` settings and credentials, and ours is called `atlas`.

**Step 1: inspect.** Run `ant profile list` and confirm that `atlas` is present. `ant profile set` edits keys such as `workspace_id`, `base_url` and `organization_id`, but only on an existing profile. Anyone without `atlas` should create it with `ant auth login --profile atlas`.

**Step 2: retarget, then sign in again.**

```sh
ant profile set workspace_id wrkspc_01... --profile atlas
ant auth login --profile atlas
```

The first line changes configuration only. Tokens issued earlier are not rebound, which is why the second line is mandatory.

**Step 3: expect older resources to drop out of view.** An agent, session or file created under the former workspace won't show up for a token scoped to the new one. Before reporting something as lost, read the active workspace in `ant auth status`. To keep access to the former workspace, log in to it under a separate profile such as `atlas-old`.

**Step 4: set the default.** A login that names a profile makes it active, so finish with the command that chooses the default profile:

```sh
ant profile activate atlas
```

**Step 5: update CI.** Our pipeline authenticates through Workload Identity Federation, and its federation rule needs a workspace ID. Changing `ANTHROPIC_WORKSPACE_ID` by itself won't be enough, since `ant` doesn't forward that variable into the exchange when no profile is used. Put the new ID in the `workspace_id` key of a federation profile, and name that profile in `ANTHROPIC_PROFILE`.